**`/v1/vaults/{vault_id}`: retrieve and update**

`/v1/vaults/{vault_id}` addresses one vault in the Claude API's beta Vaults API, where `{vault_id}` stands for that vault's identifier. The Retrieve a Vault operation uses GET on this path. The Update a Vault operation uses the same path, and its method is POST.

```
GET /v1/vaults/{vault_id}
POST /v1/vaults/{vault_id}
```